**Questions and answers on credentials in the Zoom REST + webhooks example**

*Where does this example come from?*
It appears in "Automatic Skill Chaining: REST API + Webhooks", a reference of the general skill in the partner-built Zoom plugin, published in Anthropic's knowledge-work-plugins GitHub repository. The guide addresses workflows that need the `zoom-rest-api` skill for synchronous REST calls and the `zoom-webhooks` skill for asynchronous event processing.

*Does the app request a new access token for each REST call?*
No. It holds the token in memory and records an expiry of now plus `expires_in * 1000` milliseconds.

```js
if (tokenCache.accessToken && now < tokenCache.expiresAt - 60_000) {
  return tokenCache.accessToken;
}
```

The cached token is served until 60,000 ms before expiry. From that point the next call fetches a new one.

*What does a 401 `invalid_signature` from `/webhooks/zoom` mean?*
The value that the app computed did not equal the `x-zm-signature` header. The app builds the message `v0:{x-zm-request-timestamp}:{raw body}`, takes its HMAC-SHA256 hex digest using `ZOOM_WEBHOOK_SECRET`, and puts `v0=` in front before comparing.

*Why does the app store the body twice, parsed and raw?*
The handler reads event fields from the parsed JSON, but Zoom's signature is computed over the raw request body. The example therefore passes a `verify` callback to `express.json` and runs `req.rawBody = buf.toString('utf8')` inside it. The signature function reads `req.rawBody` when it assembles the message.